**How does the other side know my MCP server handles tasks?**

You announce it at initialization. Under SEP-1686, the MCP tasks proposal created 2025-10-20, any server or client that supports task-augmented requests (requests wrapped in a task so they can be polled and their results fetched later) MUST declare a `tasks` capability while initializing. The capability is finer-grained than a single switch. It is organized by request category, and boolean properties inside it mark which specific request types accept task augmentation. The rule covers clients as well as servers. SEP-1686 preserves the experimental design from the `2025-11-25` specification, and the draft specification moves tasks to the `io.modelcontextprotocol/tasks` extension, so confirm the current form there.